An administrator who wants to stop developers from launching Claude Code with `--dangerously-skip-permissions` sets `permissions.disableBypassPermissionsMode` in managed settings, the policy layer the organization deploys. If the goal is to narrow which rules from developers' own settings take effect, the key is `allowManagedPermissionRulesOnly`. Together those two make up permission lockdown. The underlying rules, which permit or refuse particular tools and commands, are written in `permissions.allow` and `permissions.deny`.